Kwame's PHP app for a tutoring service has a hand-edited array recording what each Claude model can do, and it goes stale with every launch. He wants to read that information from the API.

The model objects returned by `/v1/models` are the place to look, and the Anthropic PHP SDK extended them in three October 2026 releases. Version 0.55.0 (2026-10-06) added `line` to model objects, listed `disabled` among the thinking types in model capabilities, and added web search and code execution support to those capabilities. A day later, version 0.56.0 (2026-10-07) added lifecycle stage fields and a filter to `/v1/models`. Version 0.59.0 (2026-10-15) added `between_tools` to the thinking types in model capabilities.

On 0.59.0 or later, Kwame can check a model's capabilities for tool and thinking support and filter the list by lifecycle stage.